**`--mcp-config` on a workstation with `managed-mcp.json`**

The `--mcp-config` CLI flag passes MCP servers to a Claude Code session. On a workstation where an administrator has deployed a `managed-mcp.json` file (the fixed, administrator-controlled server set) that Claude Code can read and parse, the flag is refused. Claude Code exits at startup and prints:

```
You cannot dynamically configure MCP servers when an enterprise MCP config is present
```

Cloud sessions on a host with the file handle `--mcp-config` servers differently: Claude Code skips them, apart from a few exceptions, rather than exiting.